**Q: Haphazard sampling just means grabbing whatever's handy, like the first few items on the report, right?**

No. In the audit-support skill of Anthropic's finance plugin, haphazard selection for SOX control testing has a three-step method, and taking the first items on a report breaks it. First, choose items without any specific pattern or bias. Second, make sure that the selections are spread across the full population period rather than clustered in one stretch of it. Third, guard against unconscious bias. The skill gives two examples of habits to avoid: always picking items at the top, and always picking round numbers. Susceptibility to unconscious bias is one of the disadvantages that the skill lists for the method, alongside its lack of statistical validity.